To find out which scopes an admin API key received when it was made, look in the activity feed of the Claude Compliance API, served at `GET /v1/compliance/activities`. The record of a key's creation identifies the key by its tagged ID in `admin_api_key_id` and can include a `scopes` array of strings. An empty array has a specific meaning: the key is a legacy non-scoped admin key. Because `scopes` is optional, code that reads it should allow for the field being missing. The activity type that carries this information is `admin_api_key_created`.